When planning to bring your own key for data Anthropic stores, two early questions are where the key will be kept and whether it costs anything. It is kept in Azure Key Vault, AWS KMS, or Google Cloud KMS. On cost, the cloud provider hosting the key may charge for it. The key in question is a customer-managed encryption key (CMEK), which wraps the data keys that encrypt your stored data.